**What are the rules for the gateway address on self-hosted Claude Managed Agents? Any required suffix?**

One format has a required ending. `inference.gateway.url` (environment variable `CMA_INFERENCE__GATEWAY__URL`) is the URL that receives model calls, and it's required with `inference.provider: gateway`. The rules depend on `inference.gateway.format`:

- With `bedrock-invoke`, the placeholder `{model}` marks where the model ID goes.
- With `vertex-raw-predict`, `{model}` does the same job, and the URL must end in `/{model}:rawPredict`.

A valid `vertex-raw-predict` address on a made-up host looks like this:

```yaml
inference:
  gateway:
    format: vertex-raw-predict
    url: "https://models.example.com/{model}:rawPredict"
```

The setting has no default, so the self-hosted server needs a value from you whichever format you choose.